Halving an agent's per-task spend without losing accuracy took a single change in a Claude Cookbook experiment published August 9, 2026. The agent adjudicated claims through the Claude API in a multi-turn loop, using Sonnet, medium effort and automatic prompt caching, at $0.0500 and $0.0494 per task. After the change, two trials cost $0.0223 and $0.0228 per task, each scoring 10/10. Tool search, code execution, context editing, compaction and the other levers tested on that loop failed to move the frontier at that quality bar. The change that worked was one explicit `cache_control` breakpoint placed on the system block.